A freelance developer named Oskar works for two clients. One has a Claude Enterprise organization; the other builds on the API through Claude Console. He planned to write one tool that reports the newest release of each add-on and run it for both.

The plan fits only the first client, and only under one condition. The endpoint he needs, Get Plugin Version (`GET /v1/organizations/plugins/{plugin_id}/versions/{version}`), belongs to the Plugins API, which is available to Claude Enterprise organizations only. Claude Platform (Claude Console) organizations cannot use it, which rules out his second client. Organizations with HIPAA readiness enabled are excluded too, so before starting Oskar has to confirm that the Enterprise client does not have that setting turned on.